A podcast platform uses the Claude API for two jobs: answering listeners' questions in a live chat, and writing episode summaries that appear the next morning. Both go through the same immediate request path, because that code was written first. The developer is looking for savings that leave the writing quality alone.

A cost profile should establish latency tolerance: is a user waiting on every response, or can some work batch? Batch processing is a free win, lowering what the application pays without lowering output quality. It does add latency, so it suits only work that can wait.

She goes through each call site and marks who waits on it. Chat has a listener watching the screen. The summaries have no one waiting, so they become batch candidates. With Usage and Cost Analytics API access, grouping by `service_tier` shows what already batches, except in Claude Enterprise organizations.